**Q: My Agent SDK run ended in `error_max_structured_output_retries`. That means the agent's JSON failed validation, right? My schema is two fields and I can't see how.**

That assumption doesn't always hold. In the Claude Agent SDK, a structured output run can end with `error_max_structured_output_retries` even though no validation failure occurred. The second path is a model fallback, which can retract an output mid-stream after that output was already completed. If no retry replaces the retracted output, the run has nothing valid left to return and ends with the same error subtype you would see for validation failures. Your two-field schema may be fine. Read the `errors` list on the error result message, which tells you whether validation or a fallback retraction was responsible.